**Timeline of checks in a Claude Code Migration Kit run**

The Claude Code Migration Kit places each check on translated code at a particular point in the migration. It calls these checks referees and states that every referee has a price, which decides its position in the loop.

**During Step 3 or at Step 4: the typecheck.** Where the target's typecheck is cheap, as in TypeScript and Go, the compile step dissolves into translation and the typechecker runs inside each unit's loop. Otherwise it is batched into Step 4.

**Step 5: running the program.** The first proof is hello world. The second is the smallest end-to-end command that the binary supports. The principle is cheap proofs before expensive ones.

**Step 6: matching behavior.** The judge depends on the old tests. If they exercise the public surface, meaning the CLI, API or exported interface, they run directly against the new code. Each failure is then run against the old code as well and sorted into regression, inherited or environment. If the old tests import internals of the source language, the judge is the portable parity harness from `prompts/00b-judge-setup.md`, which runs on both old and new code so that the results can be diffed.

**After the Step 6 done-gate: deferred markers.** `prompts/06-post-parity.md` burns down three kinds of markers that were put off earlier:

```
BUG(port)
TODO(port)
PERF(port)
```

Every fix lands as its own flagged change, and a parity re-run proves each one.